**Acting on behalf of another Zoom user**

Acting for someone else in Zoom is possible for users with Schedule Privilege or with role-based access. An app built on the Zoom API faces one more condition in this situation. Whenever the resources it touches belong to a user who is not the app's installer, that user needs to have given authorization. The partner-built Zoom plugin's API Architecture guide, in anthropics/knowledge-work-plugins, calls this authorization shared access permissions.